An IT generalist at a consultancy wants internal sites readable by Claude in conversations, without letting commands contact them, while coding sessions get package downloads.

Each entry of `allowedEgressHosts`, the outbound host list in Claude Desktop on 3P (third-party deployments), has three attributes that express this. The required `host` takes a host, a wildcard such as `*.corp.com` (subdomains only), `$packageManagers` for GitHub and common package sites, or `*` for all. A host or wildcard may end in `:port`, though Code ignores the port. The optional `surfaces` names the part of the app, `claude` or `code`, and means both when omitted. The optional `tools`, set to `WebFetch`, opens the host to web fetch alone; without it, commands can reach the host too.

```json
[
  {"host": "*.corp.com", "surfaces": ["claude"], "tools": ["WebFetch"]},
  {"host": "$packageManagers", "surfaces": ["code"]}
]
```

Note that `$packageManagers` lets commands send data to `github.com`.